A brewery inventory app has one HTTP client setting, "cache for N seconds", and its developer is trying to choose a single N for the job that checks Anthropic's signed record of access events. No single number works.

The Access Transparency transparency log (beta, served through the Compliance API) sorts its responses into two groups by `Cache-Control` header:

| Response | `Cache-Control` |
| --- | --- |
| Full tiles (Merkle hashes) and full entry bundles (leaf bytes) | `private, max-age=604800, immutable` |
| Checkpoints, proofs, keys, partial tiles, errors and everything else | `private, no-store` |

The first group never changes, so the requesting client can reuse it. The second group is not to be stored in a cache at all, and that includes a partial tile or a `404`. The developer should drop the fixed N and have the client follow the header on each response.